The account that a browser was already logged in to must never receive the `sub` of someone else's Claude sign-in. The case arises in sign-up from a connector (signing in with Claude, a beta service on Claude Platform) when your server treats a logged-in person as logged out and they then sign in as a different person. You decide which account to use, log the person in to it, and name it on your permission screen. `sub` is the value by which you look up a person's account.